Census pages and parish registers pile up in a genealogy agent's conversation on the Claude API. Its developer wants the oldest records gone and wonders whether it matters if his own code removes them or the API does.

It matters on models that run the preserved-thinking check; Anthropic's Preserved thinking page lists which ones do. The check compares the conversation as the client sent it. If his code trims earlier turns before sending, that counts as a history edit, and the thinking blocks (the model's earlier reasoning) that follow the edit become invalid.

Server-side context editing, which clears old tool uses or thinking, and server-side compaction, which summarizes and continues, do not count as edits. They are the safe way to clear on these models. He should send the history unchanged and let one of them do the trimming, treating context editing as a way to make room, not to save money.